`MockHttpClient` is the test mock in the Claude API Rust SDK (beta), found at `anthropic::transport::mock::MockHttpClient`. It is enabled by `cargo add --dev anthropic --features test-util`. Its `push_message` method queues a reply, and its `client()` method gives the client to pass to the code under test.

```rust
let api = anthropic::transport::mock::MockHttpClient::new();
api.push_message(Message::mock("Hi"));
let client = api.client();
```